**Q: Our dev machines aren't directly reachable, so we hop through an intermediate server first. Does that rule out remote Code sessions in Claude Desktop on 3P?**

It doesn't. That intermediate server is a jump host, and administrators can allow jump hosts for SSH remote sessions in Claude Desktop on third-party (3P). An SSH remote session runs the Claude Code engine on the remote machine and keeps the interface on the user's device. When connecting, Claude Desktop applies the host's entry from the device's `~/.ssh/config`. One requirement is separate from how users reach the machine: the host that runs the engine needs its own network route to your inference endpoint. The feature is off until you allow hosts, and it requires Claude Desktop 1.40609.0 or later.